**Quick one: my coordinating agent lists a research agent. Which version of the research agent is it tied to?**

It's tied to a single fixed version. In Claude Managed Agents (beta, header `managed-agents-2026-04-01`), an agent can name other agents to hand work to in the `predefined_agents` list under `subagents` or `workflows` in its `multiagent` block. The platform sets the version behind each reference at two points: when the listing agent is created, and each time an update to the listing agent includes that list. Between those points the reference stays put. If a reference leaves out `version`, it receives whichever version is latest at the moment it is set, and then it holds there.